Effort is the option in Claude that a user of Claude Opus 5.5 opens to move between levels such as Medium, the default, and High. It is reached in two steps: click the model name next to the send button, then choose Effort. Anthropic gives these directions in its November 12, 2026 article on using Opus 5.5 for knowledge work.